Dmitri's test of unattended Claude sessions didn't pass, and the table of results points him toward a gateway. His university department never bought a gateway product, so he is unsure where to look.

The department runs Claude Desktop on 3P with the Claude API (`inferenceProvider` set to `anthropic`), and Dmitri is following **Test Auto mode checks on one device** to confirm that the provider reviews Claude's actions in Auto mode. For this provider, a results-table entry that says to check a gateway refers to the proxy set with a base URL key, if the deployment uses one. Dmitri remembers that he configured such a proxy when he set up the lab machines, so that proxy is what he inspects. He then reruns the test, looking for a diagnostic report that shows a `verdict` line and doesn't show a `no_verdict` line.